Priya is building a desktop assistant that calls tools on remote servers. One call to a weather tool comes back unfinished, asking for a GitHub username, and she isn't sure how to send the user's answer.

The Model Context Protocol (MCP) covers this in SEP-2322, Multi Round-Trip Requests, a Final Standards Track proposal created 2026-02-03. For ephemeral tools, which accumulate no server-side state, an `input_required` result ends the original request. Her client sends a new `tools/call` with a different JSON-RPC id and the same `name` and `arguments`. It adds the answers in `inputResponses` and echoes `requestState`, an opaque string that the client must not interpret:

```json
{
  "jsonrpc": "2.0",
  "id": 3,
  "method": "tools/call",
  "params": {
    "name": "get_weather",
    "arguments": { "location": "New York" },
    "inputResponses": {
      "github_login": { "action": "accept", "content": { "name": "octocat" } }
    },
    "requestState": "foo"
  }
}
```

Her first call used id 2. SEP-2322 records the design as accepted, so later changes appear only in the current MCP specification.